**`/usr/bin/ssh` alongside a wrapper script in Claude Desktop**

`/usr/bin/ssh`, the system `ssh` on macOS and Linux, shares the work of a Claude Desktop SSH remote session when the first `ssh` on the user's `PATH` is a script and the `sshClientPath` setting is unset. The script makes the connection. `/usr/bin/ssh` then runs the commands, file transfers, and terminals on that connection.